Whether an agent's eval cases come from live systems or historical records, Anthropic's forward deployed engineers want the inputs left as messy as production, never cleaned up in advance or hand-picked, and mixed among common paths, edge cases and known hard variants in roughly today's proportions. Each label should come with its reasoning, the set should be versioned and locked, some cases should be held out, and the handling of sensitive data should be settled before it is moved. These are the six eval-set rules in the FDE playbook's step 07, "Create the evals."